**Q: With humans and agents both writing into Jetpost, I'd expect it to show authorship and let me limit access. Does it?**

It does both, according to the plugin's listing in the Claude marketplace. Under the heading of workspaces and permissions, Jetpost lets you organize notes by team and control who can view, comment or edit. On authorship, the listing says that you can see who wrote what, and it distinguishes three kinds of author: you, a teammate or an agent. A note written by an AI agent can therefore be told apart from one written by a person on the team.